Getting new engineers and contractors up to speed on an unfamiliar codebase became meaningfully faster at Bubble, according to Anthropic's case study of the no-code company. The tool involved is one that most of Bubble's engineering team uses and that every new hire is onboarded to on day one: Claude Code.